An invoice-parsing service in C# has long nudged Claude toward JSON by writing the first character of the reply itself: the request ends with an assistant turn containing `{`. After the team moves to `claude-opus-5-6`, every such request comes back with a 400 error.

That trick is called prefilling the assistant message. In the Anthropic C# SDK it means placing a trailing `AssistantMessageParam` at the end of the input messages. The Claude API does not support it on Fable 5, 5.1 and 5.2, Mythos 5, 5.1 and 5.2, Opus 4.6 and later, Sonnet 4.6 and later, or Claude Haiku 5.5. On those models the request returns a 400.

Structured outputs are the replacement. The team removes the trailing `AssistantMessageParam` and specifies the output format through `OutputConfig.Format` on the request instead.